**Timeline of a Screen Share Capture Session with the Zoom Meeting SDK for Windows**

This sequence follows the screen share example in the partner-built Zoom plugin in Anthropic's knowledge-work-plugins repository. The delegate mentioned throughout is the example's class `ZoomSDKShareRendererDelegate`, which receives the SDK's callbacks.

**Setup.** The app asks `IMeetingService` for two controllers. `GetMeetingShareController()` yields an `IMeetingShareController`, and `GetMeetingRecordingController()` yields an `IMeetingRecordingController`.

**Start.** `StartRawRecording()` is called on the recording controller first, since the example marks it as required for raw data access. Next, `createRenderer()` supplies an `IZoomSDKRenderer`. The share controller's `GetViewableSharingUserList()` tells the app who is sharing, and `subscribe(userId, RAW_DATA_TYPE_SHARE)` on the renderer requests that user's frames.

**Status changes.** Whenever the renderer's status changes, `onRawDataStatusChanged` is called with a `RawDataStatus`. For `RawData_On` the example prints "[Share] Raw data: ON", and for `RawData_Off` it prints "[Share] Raw data: OFF".

**Each frame.** Inside `onRawDataFrameReceived`, a null frame pointer causes an immediate return. Otherwise the frame count goes up by one, and the frame's width and height are checked against the previously stored values so that a resolution change can be reported. A progress message appears once every 30 frames. If file output is on, the Y, U and V planes, which carry luminance and the two chrominance components, are written in that order to a `std::ofstream` opened in `std::ios::binary` mode.

**Shutdown.** Calling `unSubscribe()` on the renderer ends the subscription. The output file is closed when `onRendererBeDestroyed()` runs, and the delegate's destructor performs the same closing step.